Consider a repository whose own script already runs and grades test cases for a Claude app. The Claude API skill's eval workflow keeps that script and does not swap it out. One check comes before any hillclimb rounds (`/claude-api hillclimb`) begin: does the script take variant, model and reps flags, resume, back off, cap the time for each case, write failures to a sidecar, and gate on harness integrity? Those are properties of the skill's own template, `runner-scaffold.mjs`.